A solo developer has received a finished Sketch file from a contractor. She needs the icons and images sorted and saved out, and she needs the screens themselves turned into something she can build on. The Sketch listing on the Claude marketplace names both jobs among the things Sketch's MCP server allows with Claude: users can organize and export assets, and they can generate screens and components as code. The MCP server is part of the Sketch Mac app and runs locally on her device with any open document. With Sketch running and the contractor's file open, she presses S to open the command bar, types "MCP" and selects "Start MCP Server" before beginning either job.